A parent tracking family plans might want important commitments picked out of email and calendar events, along with current school calendars, community events nearby and weather forecasts from the web. A university student learning a new topic might want a personalized study plan based on notes and materials from earlier courses plus recent academic research and learning resources. Anthropic gave both cases on April 15, 2025 as examples of using Claude's Research feature together with Google Workspace.